**Q: The docstring on the Claude Cookbook's `FlexibleOrchestrator.process()` mentions running subtasks in parallel. So all the worker calls fire at once, on some smaller model?**

Neither is the case in the Python code. Workers (the LLM calls that perform each subtask) run one after another in an ordinary `for` loop over the parsed tasks:

```python
for i, task_info in enumerate(tasks, 1):
    print(f"[{i}/{len(tasks)}] Processing: {task_info['type']}...")
```

That is why the sample run prints `[1/3] Processing: technical-specifications...`, followed by `[2/3]` and `[3/3]`. The model is shared too: the orchestrator's planning call and every worker call pass `model=self.model`, which defaults to `claude-sonnet-5-5`. The pattern is not recommended when latency is critical, because multiple LLM calls add overhead.